**Which plugin components load on each rollout route**

Claude Code managed settings install an organization's plugin on developers' machines with every component loading. Organization settings on claude.ai behave differently: the components that load depend on the surface where the member uses the plugin, such as chat or Cowork. A Team or Enterprise organization using organization settings can check plugin feature support across platforms to see what each surface loads.